`meta-budget-bid-review` reviews Meta budgets and bid strategies as part of Meta Ads Skills by PaidSync.ai, a Claude marketplace plugin for Facebook and Instagram ads. The review includes month-end pacing against the monthly budget, campaign or ad set budgets, and budget spread against results. It also examines the bid strategy and any cost or ROAS (return on ad spend) goals.